Searching the live web with results ranked for the target country, and reading any web page in full as clean Markdown, are jobs that the Oxylabs Web API plugin for Claude handles through the MCP tools of the Oxylabs Web API. The plugin component responsible for this searching and reading is named `oxylabs-web-api`.